Version 1 of the Anthropic Python SDK makes these breaking changes relative to `0.x`:

- The HTTP layer is built on `httpx2`.
- `.with_raw_response` returns the new response classes.
- The legacy Text Completions API is removed.
- Deprecated request parameters are removed.
- Deprecated type aliases and exports are removed.
- Deprecated helper arguments and behaviour are removed.
- Header names are matched case-insensitively.
- Header values given as bytes no longer work.
- On Bedrock, a region is now required.
- On Bedrock, unknown streaming events are skipped.